When a meeting bot needs to prove it is signed in as a particular Zoom user, it presents a credential obtained from the Zoom REST API. That credential does not last long: the Zoom plugin in Anthropic's knowledge-work-plugins repository describes its lifetime as configurable, with 1-2 hours being typical. The name for it is the Zoom Access Key, or ZAK token.